**We have two Claude Platform on AWS workspaces, one created in August 2026 and one in October 2026. Is content in both kept on AWS infrastructure?**

Only the October one comes with that assurance. The general rule for Claude Platform on AWS is that Anthropic processes and stores your content, such as prompts and outputs, on AWS infrastructure. The exception depends on when a workspace was created: if that was before September 18, 2026, 00:00 UTC, Anthropic might process and store its content outside AWS. Your August workspace falls under that exception, and the October workspace does not. In both cases Anthropic is the party doing the processing, not AWS. For the handling of content and of metadata, read Anthropic's data use policies at https://www.anthropic.com/legal.